**Where the name comes from, and what it may contain**

Lena, an operations analyst at a Claude Enterprise company, called her package `Quarterly_Close Helper`, and the upload was rejected. She looked for a form field to override the name and found none.

With Create Plugin (`POST /v1/organizations/plugins`) in the Claude Plugins API, the Plugin's `name` comes from the uploaded manifest, `.claude-plugin/plugin.json`. The `display_name`, `description` and `manifest_version` come from the manifest too, so the correction belongs in that file.

A `name` may contain lowercase letters from any alphabet, digits and hyphens, up to 64 characters. Uppercase letters, spaces, underscores and other punctuation are rejected. Lena's choice has capitals, an underscore and a space, so she changes it to `quarterly-close-helper` and uploads again.

The Plugins API is not offered to Claude Console organizations or to organizations with HIPAA readiness enabled.